A Mac administrator at an architecture practice wants designers to restart Claude Desktop soon after a configuration change. She serves a short window, yet machines that carry her device-management profile are not using it. The practice runs a third-party (3P) deployment.

The window before a required restart is `relaunchEnforcementHours`. For 3P deployments, Claude Desktop v1.46388.1, released 2026-09-04, changed its default from 1 hour to 24 hours and made the key settable from device management.

Precedence explains her symptom. A device-management profile that sets any app-behavior key takes precedence over a served value for this key, so such a profile should set `relaunchEnforcementHours` too. She adds it to her profile. For served configuration, the same release moved the key from `bootstrap.relaunchEnforcementHours` to `lifecycle.relaunchEnforcementHours` and stopped reading the old path.